# Troubleshooting: failures after updating to Claude Desktop v4.16336.0

These entries cover errors tied to the release of 2026-11-03, which bundled Claude Code 2.1.317.

**Requests fail with `UNABLE_TO_GET_ISSUER_CERT_LOCALLY`.**
Cause: sessions began ignoring cross-certificates between old and renewed private root certificate authorities (CAs) in the certificate store. A proxy's or gateway's issuing CA that names one of them by serial number, in its Authority Key Identifier, can trigger the error.
Fix: add that issuing CA to the certificate store.

**Fast mode requests on Claude Opus 4.8 return an error.**
Cause: fast mode for Opus 4.8 was deprecated as of October 30, 2026, and its removal was set for November 30, 2026. After removal, the request errors and does not fall back to standard Opus 4.8.
Fix: stop requesting fast mode on that model.

**SSH from Windows no longer connects (third-party, or 3P, deployments).**
Cause: over OpenSSH, which became the default, the program that opens the connection changed from `Claude.exe` to `ssh.exe`. A firewall or endpoint rule that permits SSH by program may cover only the first. The built-in SSH library does not step in when `ssh.exe` starts without network access.
Fix: allow `ssh.exe` too.

**A hook blocks calls on a Windows PC (3P deployments).**
Cause: the PC lacks Git for Windows, and a `PreToolUse` or `PermissionRequest` hook has a command that is only a quoted path or string, with no `shell`, no `args` and no `"onFailure": "continue"`.
Fix: install Git and reopen Claude. For an `.exe`, the alternative is to remove the quotes from the command and add `"args": []` and `"onFailure": "block"`.